# Questions and answers: message threads and server-side fallback

These answers cover the server-side fallback beta (`server-side-fallback-2026-07-01`), available on the Claude API and on Claude Models on Google Cloud (Anthropic managed) for supported models such as `claude-fable-5` and `claude-opus-5-5`. It retries a refused request on a model chosen through the `fallbacks` field.

**Will every model that I list be tried on a message thread?**
Not necessarily. On a thread, the API might skip a fallback model.

**What happens on the next turn of an ordinary conversation after a fallback model answers?**
Sticky routing can take over. Later requests for that conversation that set `fallbacks` are sent directly to the model that answered, with the settings from its entry in `fallbacks`. The requested model neither runs nor appears on the bill for that turn.

**Does a thread get the same shortcut?**
No. A request that continues a message thread doesn't use sticky routing, and it doesn't start it either.

**Outside threads, how does the API recognize the conversation?**
The request has to begin with the same `system`, the same `tools` and the same messages, and it has to name the same model. Rewriting the system prompt between turns breaks the match.

**How far and how long does the routing reach?**
It is limited to one workspace. It lasts about 1 hour, counted from the most recent request that it served, not from the original refusal.

**Can I depend on it when all of those conditions hold?**
No, because it is best effort. The requested model may run again on any turn, so the code must accept both outcomes. The top-level `model` of the response names the model that produced the returned message.